Artifacts are things Claude makes for a user, such as a document, a dashboard, a prototype or a small interactive tool. Making one starts with asking Claude for an artifact and describing what the user wants to see. After the first version arrives, the user can request changes in plain language. Kevin Martin describes these getting-started steps in "How the Claude Code team uses Artifacts," published December 16, 2026.